An engineer supporting his company's finance team is curious about what Claude actually sends when a colleague says "collect the data for my wallets" in Tres Finance. The answer is in the `tres-data-collection-commit` skill of the TRES Finance plugin for Claude Code. To start a commit, which is Tres's on-chain data collection for onboarded wallets, the skill runs the GraphQL `triggerCommit` mutation through the `execute` tool of the TRES MCP:

```graphql
mutation TriggerCommit(
  $balancesOnly: Boolean
  $internalAccountIds: [ID]
) {
  triggerCommit(
    balancesOnly: $balancesOnly
    internalAccountIds: $internalAccountIds
  ) {
    status
    message
    commitId
  }
}
```

Two variables carry the user's choices. `$balancesOnly`, a Boolean, sets whether to collect balances alone or full data, and `$internalAccountIds`, a list of IDs, sets which wallets are covered. The mutation requests three fields in return, `status`, `message` and `commitId`, which Claude uses to report the result.